Before he approves time for automated reporting, Graham, a VP of engineering, asks a simple question: what will actually be in the document Claude writes about the team's Claude Code use?

The Claude Code ROI guide in anthropics/claude-code-monitoring-guide lists what a report generated from its prompt template includes. There are Mermaid visualizations, meaning diagrams written in Mermaid, for tool usage, costs and productivity metrics. There is analysis of tickets from Linear, the project tracker; the guide's sample covers tickets KAS-10 through KAS-15. The report also gives actionable recommendations based on actual usage patterns, along with cost breakdowns and ROI calculations.

As an illustration, one insight in the guide's sample reads: "MultiEdit tool shows 92% acceptance rate but low usage - opportunity for training." That figure comes from the sample, and Graham's own report would draw on his team's metrics and tickets.